Every API resource on Claude Platform on AWS, with Safety Cases resources as the one exception, is readable by a principal whose IAM policy carries the `Get*` and `List*` wildcards. If an application should see less than that, replace its managed policy with a custom one that names just the required actions. The managed policies that include these wildcards are `AnthropicReadOnlyAccess`, `AnthropicInferenceAccess` and `AnthropicLimitedAccess`.